Claude Code was already in use among electrical engineers for auto-generating reference designs in Zener, according to Anthropic's December 12, 2025 article on Diode Computers. Zener is Diode's language for describing circuit board schematics, and the designs were generated from unstructured documentation before being reviewed. Anthropic said the environment was novel, with domain-specific tooling and a need for deep subject matter expertise. That left room to improve both Claude's agentic performance at generating reference designs and its general understanding of this electrical engineering task.